A developer at a furniture retailer has a support chatbot that answers well until a customer asks where an order is. The order status sits in the shop's own database, and the developer has been pasting rows into the prompt by hand to test replies.

Tool use on Claude Platform, also known as function calling, addresses this gap. It connects Claude to external tools and APIs by letting Claude call functions, either ones the developer defines or ones Anthropic provides. For the retailer, the developer defines an order lookup function and lists it in the `tools` parameter of a Claude API request, with a name, a description and an `input_schema` for its arguments. When Claude returns a `tool_use` block, which is a structured request to call that function, the shop's code runs the lookup. An Anthropic-provided tool such as `web_search` goes in that same parameter.